**Recognizing a bash code execution output block**

An object in the Claude platform's beta Messages API whose `type` is `"bash_code_execution_output"` carries one other field, a string named `file_id`.

```
- type: "bash_code_execution_output"
- file_id: string
```

Two types in the API share this two-field shape. One is `BetaBashCodeExecutionOutputBlock`, and the other is its parameter form, whose name adds the suffix `Param`: `BetaBashCodeExecutionOutputBlockParam`.